**Q: My hunch is that a bug-finding agent does better with tools beyond just reading files. Is that borne out?**

It is, according to Anthropic's "Using LLMs to secure source code" (May 27, 2026). Anthropic recommends code search tools such as grep and glob, plus security tools your team might use, such as SAST (static application security testing) scanners or fuzzers. It also suggests asking the model which tools a task needs, providing them, and letting it build its own. One pentesting team added tools to send requests, check responses, and query traffic logs. Its agent no longer had to guess whether a path was reachable and could test each candidate against the running application, which improved that team's true-positive rate to nearly 100 percent.